Yuki plans to forward a finished argument to a colleague who will check it line by line and will receive one file only. She needs to know that the write-up will not lean on scratch notes.

The solo skill of the math-proof plugin sets that requirement for its deliverable, `DIR/proof.md` in the run directory. The skill tells Claude that `proof.md` is read on its own by a referee who cannot open any other file, including the notes. It must therefore be self-contained, with every argument the solution relies on written out in full. Claude writes it when the problem is resolved or when it has taken the problem as far as it can. An incomplete result still gets written up, since the skill states that "A partial answer is much more useful than none."